Two failures show up in the logs of a crossword-publishing tool on its first day against a self-hosted Claude Managed Agents server. The step that tells the agent what a finished puzzle looks like returns `400`, and a separate call left over from the hosted integration returns `404`.

Both calls use hosted Claude Managed Agents features that a self-hosted server doesn't have, and they are handled differently.

The `400` comes from defining a session outcome. The replacement is to describe the task in a `user.message` event, for example by stating the grid size, the theme, and the number of clues that the puzzle needs.

The `404` comes from a Dreams request. Here the fix is deletion: the developer removes the Dreams calls from the client.